# Comparison: legal teams using Claude at Anthropic, Gusto and Accenture

Anthropic's article "More ways to work with Claude: Sheets, Whiteboards, and Interactive Connectors" describes legal work at three organizations, in differing amounts of detail.

| | Anthropic | Gusto |
|---|---|---|
| Builder | The legal team, which doesn't write code, working with Claude | One member of the commercial legal team, in a few hours |
| Tool | A Slack-based legal review tool | A tool for producing contracts |
| Function | Automatically draws redlines from the team's own playbook | Turns negotiated terms into signature-ready contracts |
| Before | Marketing reviews took three days | Turnaround took over a week |
| After | 24 hours | Hours |
| Human review | Easy fixes are made before a lawyer reviews the draft | The builder still reviews anything negotiated |

Both accounts come from Anthropic, and a person remains in the review step in each.

Accenture's contribution is a statement with no figures: "At Accenture, Claude is helping us transform the way our legal teams work."

The same article reports team-built work outside legal departments. Anthropic's finance team turned a long business update document for executives into an interactive page, which the whole team now updates together with Claude. Datadog said its product managers use Claude to move much faster from an idea to a feature brief, PRD (product requirements document) and testable prototype.

Teams can also ask Claude to build a custom artifact, meaning a work product designed for how they operate. A contract review table is one of Anthropic's examples, along with an account tracker, a daily briefing and a project status board.